**I left a typo in the system prompt of version 2 of my Claude Managed Agents agent, and we're on version 5 now. How do I go back and patch version 2?**

You can't patch it. An agent in Claude Managed Agents (the persisted configuration of model, system prompt and tools) keeps an append-only version history. Once a version exists it is immutable, and no edit reaches back into it.

Changes only move forward. When you send the corrected prompt with `POST /v1/agents/{id}`, the change is recorded as a new version at the end of the history, which would be version 6 in your case. Version 2 stays exactly as it was saved, typo included, so a session pinned to version 2 references that original configuration.